Salesforce and Anthropic had a working relationship between their security teams, according to Anthropic's interview with Salesforce executive Meir Amiel, published December 18, 2026. The two teams had worked closely together on new security and privacy capabilities, and the stated intent of those capabilities was to make frontier AI more practical for enterprise use. The article closed with a disclosure: "Salesforce Ventures is an investor in Anthropic."